Enabling the egress gateway on Docker Compose, so that self-hosted Claude Managed Agents sandboxes reach the internet through the `cma-egress` proxy, takes a host list and an extra Compose file. The hosts are written comma-separated as the value of `CMA_EGRESS__ALLOWED_HOSTNAMES`. The extra file, `docker-compose.egress.yml`, is loaded by way of `COMPOSE_FILE`. Both lines go into `.env`, working from the directory where `docker-compose.yml` lives, before you bring the stack up:

```bash
echo 'CMA_EGRESS__ALLOWED_HOSTNAMES=api.github.com' >> .env
echo 'COMPOSE_FILE=docker-compose.yml:docker-compose.egress.yml' >> .env
docker compose up --build -d
```